**I noticed a "Verified" badge on Toggl Time Tracker in the Claude marketplace. I take it that means Anthropic has confirmed who the developer is?**

That's correct. "Verified" is the developer tier shown on the Toggl Time Tracker plugin, which tracks time and pulls reports from Toggl Track. The marketplace explains the label this way: "Verified plugins come from developers whose identity Anthropic has verified." The tier describes the developer behind the plugin, and the thing Anthropic has checked is that developer's identity. On the listing, the badge appears under the heading "Developer tier," with a "Learn more" link beside the explanation.